**Seeing an agent's tools through the Anthropic Terraform provider**

Inspecting the tools of an existing agent in Terraform means looking at three read-only nested attributes per entry. Their names are `custom`, `mcp_toolset` and `agent_toolset_20260401`. The Anthropic Terraform provider (public beta, source address `anthropics/anthropic`) places them in each element of the agent's tools list, which its `anthropic_beta_agents` data source calls `items.tools`.

```text
items.tools.custom
items.tools.mcp_toolset
items.tools.agent_toolset_20260401
```